Claude Opus 5.6, Claude Opus 5.5, and Claude Opus 5 are the Opus versions named in the Claude API's good-standing rule. On a request to any of the three, the API can drop a thinking block, meaning reasoning sent back from an earlier turn, that came from another account no longer in good standing. The request isn't rejected, and the model responds without what the block contained.